Organization admins alone can edit a certain type of Workload Identity Federation rule or change the signing keys of its issuer. An admin must also be the one to create it, using the Claude Console, and its target service account has to hold the `admin` organization role. These conditions apply to the rule that lets a token read a flagged message, from any of the organization's workspaces, through the Safety Cases API. Its `oauth_scope` is `flagged_messages:read`.